The in-house proxy that Amara maintains for an engineering consultancy validates requests as an OAuth resource server, so it expects tokens addressed to itself. The token arriving from Claude Desktop is addressed to the desktop app's client ID instead.

Claude Desktop on third-party (3P) picks the bearer token with `bearerTokenType` in the `inferenceIdpOidc` object (since version 2.7032.0). The default, `id_token`, has `clientId` as its audience (`aud`), which explains what Amara sees. The other value, `access_token`, is for a gateway, proxy, or server that validates as an OAuth resource server, and its audience must be that gateway, proxy, or server.

With Entra ID the scopes decide the audience, so she adds the proxy's API scope:

```json
{
  "inferenceIdpOidc": {
    "clientId": "<client-id>",
    "issuer": "https://login.microsoftonline.com/{tenant-id}/v2.0",
    "bearerTokenType": "access_token",
    "scopes": "api://<server-app-id>/.default"
  }
}
```